**Reading guide: three kinds of claim in the Augment Code case study**

Anthropic's case study on Augment Code, a company that uses Claude on Google Cloud in its tools for enterprise developers, contains statements of different kinds. A reported outcome, a testing practice and a stated ambition each carry their own conditions.

**A reported outcome.** The headline "4-8 months to 2 weeks" refers to one enterprise customer of Augment. The longer figure was that customer's CTO's initial estimate for a project, and the shorter figure is the time the project took with Augment's tool. It is not presented as an average across customers.

**A testing practice.** Augment evaluates available AI models on a regular basis, using contractors who work on real-world code tasks. The case study says Claude consistently performed well in this testing. It gives no scores and does not say which Claude versions were tested.

**A stated ambition.** Co-founder Scott Dietzen said the company set out from the start to augment human software engineers rather than replace them. "Humans have a deep understanding of how software should evolve to meet business needs," he said. "We want to accelerate development by removing the technical barriers that slow teams down." CTO Igor Ostrovsky described work that was in progress when the case study was written: "We're building agents that can accomplish larger tasks independently while gaining deeper understanding of organizational knowledge and data." His statement describes what Augment was building, not a delivered result.